A `url_not_allowed` failure on `web_search` or `web_fetch` can come from a configuration clash in a Claude Managed Agents multiagent session (beta). In such a session, a coordinator agent delegates to the agents on its roster. When a roster agent's `allowed_domains` list has no domain in common with the coordinator's allow-list, the web tool is still present for that agent, but every call it makes fails with `url_not_allowed`. Having the tool configured on the roster agent is therefore no guarantee that it can reach any site.